`"drop_block"` is one of two remedies after your own code summarizes or cuts older turns of a Claude API conversation on a model with preserved thinking. Such a cut makes the thinking in the kept turns fail the prefix check, the test that content before a thinking block is unchanged. You can send `"drop_block"`, or you can remove that thinking from the kept turns yourself. A turn without its thinking is still read by Claude.